**Refactoring walkthrough: growing a one-off Claude token script into a diff tool**

*Stage one: a single measurement.* The starting point uses the Anthropic Python SDK to ask the Claude API's `count_tokens` endpoint for the size of one file and prints the result.

```python
from anthropic import Anthropic

client = Anthropic()
resp = client.messages.count_tokens(
    model="claude-opus-5-6",
    messages=[{"role": "user", "content": open("CLAUDE.md").read()}],
)
print(resp.input_tokens)
```

This answers how large `CLAUDE.md` is today on `claude-opus-5-6`, the model assumed here for inference. It has the file read built into the request, so it cannot measure anything else.

*Stage two: extract a function.* A new requirement asks how much the uncommitted edits add. The endpoint is stateless, so it holds no earlier count to compare against. Both versions must be submitted separately, which means the request now runs twice. Moving it into a function whose parameter is the text avoids repeating it:

```python
def count(text: str) -> int:
    return client.messages.count_tokens(
        model="claude-opus-5-6",
        messages=[{"role": "user", "content": text}],
    ).input_tokens
```

Where the string came from no longer matters to `count`. It can be a file's contents, a command's output or a literal.

*Stage three: supply both versions.* Git provides the text as of the latest commit, and the disk provides the text as it stands now.

```python
import subprocess

before = subprocess.check_output(["git", "show", "HEAD:CLAUDE.md"], text=True)
after = open("CLAUDE.md").read()
print(count(after) - count(before))
```

The final line makes the two API calls and performs the subtraction locally, with the working copy's count first and the committed count second. The printed value is the number of tokens that the edit added, or a negative number if it removed some.